**Architecture review notes: a fallback chain headed by Claude Mythos 5**

*Proposal.* A verified team's triage service sends requests to Claude Mythos 5 on the Claude API. It keeps Claude Fable 5.2, Claude Opus 5.6, Claude Sonnet 5.6 and Claude Haiku 5.5 as alternates. Reviewers listed what shifts when an alternate takes over.

*Effort.* The effort parameter steers how much a model thinks. Left unset on the Claude API, it is `high` for Claude Mythos 5 and Fable 5.2, and `medium` for Opus 5.6, Sonnet 5.6 and Haiku 5.5. A request rerouted from Mythos 5 to Opus 5.6 therefore runs at a different level unless the service sets one. Any model added later needs a check first: a blank default effort in Anthropic's comparison means the parameter is unsupported.

*Thinking.* All five use adaptive thinking, in which the model chooses how much to think. Four of them (Mythos 5, Fable 5.2, Opus 5.6, Sonnet 5.6) are marked "always on". Haiku 5.5 lacks that mark.

*Knowledge.* The reliable knowledge cutoff is the point through which a model's knowledge is most extensive and reliable. Claude Mythos 5 has the earliest in the chain, Jan 2026, which is also its training data cutoff. Fable 5.2 and Haiku 5.5 reach Jun 2026, while Opus 5.6 and Sonnet 5.6 reach Oct 2026.

*Output length.* On the synchronous Messages API, Claude Mythos 5 stops at 128K output tokens. A reviewer asked about the `output-300k-2026-03-24` beta header, which allows up to 300k tokens on the Message Batches API. It covers Claude Opus 5.5, Opus 5, Sonnet 5.5, Sonnet 5, Haiku 5.5, Opus 4.8, Opus 4.7, Opus 4.6 and Sonnet 4.6. Claude Mythos 5 is not listed.

*Action.* Set effort explicitly and log which model answered.